**If we move from MDM to the Enterprise Admin Console, do I have to learn a whole new set of settings for Claude Desktop?**

No. Claude Desktop on third-party (3P) is configured with the keys in its configuration reference, and those keys apply in every kind of deployment. What you know about the keys carries over.

Three things do change between configuration on the device and the Enterprise Admin Console: the place where you set the keys, the route by which they reach the app, and the way you write their values. Plan the move around those three differences. For example, a value you wrote as a string in a macOS profile would instead be entered as a field on a console page, brought in through an imported file, or sent as JSON in an Admin API request.